Getting clangd onto a machine takes a different command on each platform. Windows users run `winget install LLVM.LLVM`, Ubuntu/Debian users run `apt install clangd`, and macOS users run `brew install llvm`. The clangd program is the official LLVM/Clang language server, and having it installed on the system is a requirement of the plugin that brings C and C++ code assistance to Claude Code. Those three commands are the ones given in the marketplace listing for that plugin, Clangd LSP.